# Worked Example: A Feature Documented as Off

Suppose a network server's documentation says an experimental message type is disabled by default. Here is how Stage 1 (Default Attack Surface Reduction) of the attack-surface-analysis skill in the Claude Security plugin for Claude Code directs Claude to handle it.

**Trace the code.** The docs show configuration intent, and the stage forbids asserting reachability from docs, file names or intent. Claude follows the real path from the network listener to the message parser and records it. If it suspects parse-before-check, where input is parsed before the code tests whether that type is enabled, it confirms the order in the code before claiming it.

**Record the candidate.** Say the trace shows the parser running first. The record, stored under findings/ and named for the candidate's id so that claims can be checked against it, holds five things:

- entry point: the listener;
- authentication required: none, in this case;
- interaction required: none (0-click), in this case;
- code path: listener to handler to parser;
- LoC (lines of code) that become reachable: the parser code counted along the trace.

**Hold the gate to the hard requirement.** The gate, a patch that blocks this path, must leave a fresh default install behaving identically, with every other gate applied as well. It should keep what the developer originally intended while reducing what is reachable.

**Write the regression suite.** Claude writes tests for all basic functionality the defaults offer, such as front end, login, content creation and editing, feeds, search and API writes. The suite is meant to pass on the ungated default install as a baseline and to pass unchanged once all gates are applied. If reading shows that the gate would break even one check, it is not a zero-behavior-change gate, and Claude reworks or drops it.